Eval health checks are direct instructions to inspect evidence, and the evidence is specific: the actual code, config and data of the eval. For an evaluation suite that scores a Claude API application, each check, whether it concerns cases, scaffolding, metrics or scoring, is answered by looking at those materials. The eval's README is not what an auditor relies on to decide whether a check is met.